Dana connects her newsroom's fact-checking agent to an outside archive service. She adds the server's address in an update, and the request is rejected even though the URL is correct.

In Claude Managed Agents, the `mcp_servers` parameter of Update Agent (`POST /v1/agents/{agent_id}`, beta) lists the agent's MCP servers, and it carries a pairing rule. Every server must be referenced by an `mcp_toolset` in the agent's resulting `tools`, that is, the tools the agent has once the update applies. Unreferenced servers are rejected. Dana's fix is to send a `tools` list that includes an `mcp_toolset` for the archive server, along with the tools she wants to keep.

Other rules apply too. The list holds at most 20 servers, and their names must be unique. It is a full replacement, so existing servers must be resent. An empty array or `null` clears it, and omitting it preserves it.